**What people who haven't signed in can still see in Slack**

A Slack member who has not signed in to Claude keeps the ability to read Claude's answers in channels they're part of, and that member's posts remain available to Claude as context. Separately, a member with a connected account faces no check on where they send messages from. Both points hold even after an Owner switches on the Claude Tag toggle that requires sign-in, whether that is Team's **Restrict to your organization** or Enterprise's **Restrict to roles with Claude Tag access**.